A Compliance Access Key is the credential for reading Security posture events, the records of attestation changes in the Activity Feed of Anthropic's Compliance API. The key has to cover the organization whose events are being read. It also has to carry one of two scopes: `read:compliance_activities` or `read:org_audit`. Either scope is enough without the other. The Compliance API itself must already be enabled.